A refused Write call, with a message saying the setting blocks writes outside the working directories, confirms that Claude Code's write block is active. To trigger it, have Claude use the Write tool on a path beyond your working directories, for example `~/block-test.txt`. Choose a different location if your home directory is one of those directories. This test verifies `permissions.blockWritesOutsideWorkingDirectories`, a key that needs Claude Code v2.1.314 or later.